**Q: If a marketplace renames a Claude Code plugin I use, I have to go edit my settings by hand to the new name, correct?**

Not since Claude Code 2.1.193, provided the marketplace lists the change in a `renames` map. That release improved plugin auto-rename: marketplace `renames` maps, which give a plugin's new name, are now followed automatically, and Claude Code updates your settings to the new name. The mechanism depends on that map, so when the marketplace supplies one and you are on 2.1.193 or later, the settings change is made for you and no manual edit is needed.